**I want to delete my Claude account, but there's still a usage credit balance on it. What happens to that money?**

You lose it. Usage credits are the purchased funds that cover usage past the included limits on Pro, Max and Ultra plans, and deleting your Claude account forfeits whatever remains, with no refund. Spend the balance before you delete. Some other account changes are treated differently from deletion: credits bought directly from Anthropic are refunded if you upgrade to Team in place, move your personal account to an organization, close it with the **Start fresh** option, or it closes at a domain claim deadline.